**A three-case handler for session events**

*Got my stream open and my message sent in Claude Managed Agents. How few branches can a console handler get away with?*

The quickstart for the beta uses three. In Python, with `stream` opened by `client.beta.sessions.events.stream(session.id)`:

```python
for event in stream:
    match event.type:
        case "agent.message":
            for block in event.content:
                if block.type == "text":
                    print(block.text, end="")
        case "agent.tool_use":
            print(f"\n[Using tool: {event.name}]")
        case "session.status_idle":
            print("\n\nAgent finished.")
            break
```

An `agent.message` event holds content blocks in `event.content`, so the handler checks for `text` blocks and prints `block.text`. An `agent.tool_use` event carries the tool's name in `event.name`. `session.status_idle` means that the agent has finished, which is why that branch breaks out of the loop.